How can a product's server show who it is when it calls `auth.claude.com`, for example to exchange a one-time code during Linked billing? It can obtain a token from its identity provider and authenticate with that token. The choice of provider is open, since every OpenID Connect issuer works. The mechanism that makes this possible for a Claude Platform OAuth (beta) integration is Workload Identity Federation.